**Q: There's a Slack guest in our group DM, and Claude posted a notice about guests instead of answering my question. Can an admin change that? We're not on Enterprise Grid.**

Yes. In a workspace outside Enterprise Grid, when a Slack guest is in a group DM, Claude Tag follows the **How should Claude work in channels with guests** value on the workspace's page or on the **Slack** page in the Claude Tag admin settings. The three values behave like this:

- **Restrict** (the default): Claude posts its guest notice instead of an answer.
- **Channel only**: Claude runs with channel-only access.
- **Full access**: Claude answers.

What you saw is the **Restrict** behavior. The value can't be set for one group DM, because all group DMs in a workspace are controlled together.